**"There was an error logging you in." How do I get into my Claude account?**

*That's all it says, with no code and no explanation. What should I try?*

For a generic Claude login error like this one, there are three troubleshooting steps:

- Make sure you aren't connecting to Claude through a VPN.
- Turn off any browser extensions that are currently active.
- Clear the cache and cookies in your browser.

If the error is still there after those steps, check Claude's status page at status.claude.com to see whether an incident is active.